An agent in Claude Managed Agents that was given no token-spending level still runs at one, and for some models that fallback differs from the Messages API default. To pick the level deliberately, a developer has two options. One is to configure it on the model object that belongs to the agent. The other is to supply it in a session's model override. In both places the field is named `effort`, the Managed Agents form of the parameter that trades response thoroughness against token efficiency.